A wholesale bakery on Claude Enterprise manages its ordering agent with Terraform and now wants Claude in its Slack handled from the same configuration. After someone exported a new admin key, the existing provider block began using it too.

The Anthropic Terraform provider's `anthropic_beta_claude_tag_*` resources, which call a beta API, manage Claude Tag in Slack. They take an Enterprise Admin API key and need a configuration or provider block of their own, with `organization_id` pinned to the Claude Enterprise organization.

With that key in `ANTHROPIC_API_KEY`, any other block lacking its own credential can pick it up. The bakery sets `profile` in each of those other blocks, because the provider block comes first in the credential lookup:

```hcl
provider "anthropic" {
  organization_id = "00000000-0000-0000-0000-000000000000"
  profile         = "ordering"
}
```